Since Monday's backup, agents at a landscape-design firm have produced planting plans in new sessions, and nobody has copied those `/workspace` files yet. The firm runs self-hosted Claude Managed Agents on Kubernetes and needs to put the restored database in place. A teammate suggests stopping only the servers, since they are what talks to users.

Everything has to stop first. Swapping the databases while parts of the deployment still run can make sessions created since the backup lose their files before they are copied. The order is:

1. In every environment, stop the dispatcher, which manages sandboxes, and end the sandbox pods.
2. Stop the servers.
3. Rename the current database to `<database>_upgraded` and `<database>_restored` to `<database>`.

Stopping everything doesn't carry the files over by itself. Sessions created since the backup lose their `/workspace` files in a restore unless you copy them.